**Getting back to the subscription right now**

An hour before a demo, a consultant named Ines launches Claude Code and reads:

```text
Your ANTHROPIC_API_KEY belongs to a disabled organization · Unset the environment variable to use your subscription instead
```

The API rejected her request because the key in that environment variable belongs to a disabled organization. Since the message includes `to use your subscription instead`, the fix is to unset the variable in her shell and relaunch Claude Code.

On macOS or Linux:

```bash
unset ANTHROPIC_API_KEY
claude
```

In Windows PowerShell:

```powershell
Remove-Item Env:ANTHROPIC_API_KEY
claude
```

Once Claude Code is open, Ines runs `/status` to confirm which authentication method is active. Unsetting the variable in the shell isn't permanent by itself. After the demo she also removes the `export ANTHROPIC_API_KEY=...` line from her shell profile.